**Code review: a Python loader for Claude Enterprise Analytics API cost rows**

The submitted change prepares requests to the Claude Enterprise Analytics API, which serves cost and usage reports to Claude Enterprise organizations, and saves the rows. The relevant lines:

```python
headers = dict(auth_headers)
query = "products=chat,claude_code"

def bucket(row):
    if row["model"] is None:
        return "unattributed"
    return row["model"]

stored_rows.extend(fetched_rows)  # re-fetches recent days
```

**Comment on `headers`.** Only authentication is set. This API needs `anthropic-version` on each request, so add it here where all calls inherit it.

**Comment on `query`.** List parameters in this API take bracket notation, with the name written again for every value. Change the line to:

```python
query = "products[]=chat&products[]=claude_code"
```

**Comment on `bucket`.** Handling `None` is correct: in a report grouped by `model`, items such as code execution and some flat fees have `model: null`. The function misses an older spelling, though. Before November 1, 2026 (UTC), some of those rows hold the string `"no-model"`, which this code would treat as a real model name. Map both to one bucket:

```python
if row["model"] in (None, "no-model"):
    return "unattributed"
```

Downstream code should also accept `context_window: null` on these rows.

**Comment on `stored_rows.extend`.** Appending is risky because the job asks for recent days more than once. When grouped by `product`, cost from the latest hours can first land in a `product: null` row and then move to its product after a data refresh. Keeping the old rows next to the new ones counts that cost twice. Remove what is stored for the re-fetched days, then insert the fresh rows.